While his HubSpot deals are being tidied, a boat repair shop owner learns from an email that a customer may be selling the boat. This isn't a price, a date or a next step, yet he wants it recorded somewhere so he looks at it again later.

The `crm-autopilot` skill in Anthropic's Small Business plugin has an activity type for this. On its cleanup path it writes a HubSpot Note, type `NOTE`, with the text in `hs_note_body`. The reference file `hubspot-fields.md` reserves it for "flagging something for future review that doesn't fit a field update".

The skill doesn't create a special category for such reminders. It is told to use HubSpot's standard engagement vocabulary and not to invent custom activity types. The activity types it writes are `EMAIL`, `CALL` and `NOTE`, and the shop owner's flag goes in as a `NOTE`.